**Choosing chunk sizes for citable content**

A store's policy page covers shipping, returns and warranties, and the team wants a citation about returns to quote only the returns rule. With search results in the Claude Messages API, `claude-opus-5-6` cites whole text blocks and does not cite part of one, so the fix lies in the input. Give each topic its own entry in the `content` array of the `search_result` block:

```json
"content": [
  {"type": "text", "text": "Shipping: Orders leave within two days."},
  {"type": "text", "text": "Returns: Items may be returned within 30 days."},
  {"type": "text", "text": "Warranty: Electronics are covered for one year."}
]
```

The returns entry can now be cited by itself.